Joaquín, a QA lead, gave a background Claude Code session the clearer title "checkout flaky test". Some time later the row had gone back to its original name, and he began keeping a sticky note matching sessions to tasks.

He had hit a problem in agent view, the research-preview screen opened with `claude agents`, where a supervisor stops and restarts the processes of background sessions. Claude Code v2.1.202 fixed it. A name set with `/rename` or `Ctrl+R` on a background session began persisting when the supervisor stopped and restarted its process, instead of reverting to the name the session was dispatched with. After updating to v2.1.202 or later, Joaquín can rename with either method and throw away the note.